To run a backup model at its own default effort and not at the effort the Claude API request asked for, add this to its entry:

```json
"output_config": {"effort": null}
```

The `null` bypasses the request's value. Without it, the attempt would use the request's effort where the model supports it and drop to the default, error-free, where it doesn't. A real value on the entry takes priority over both. `thinking`, `speed` and `output_config.task_budget` resolve the same way, but a `null` `max_tokens` is treated as not set. This is `fallbacks` behavior under the `server-side-fallback-2026-07-01` beta.